Citations tagged `verify`, such as `[web search — verify]` or `[model knowledge — verify]`, carry higher fabrication risk and should be checked first, so those tags have to remain in the finished memo. Every citation needs its source tag, and the document as a whole needs the work-product header. Claude is told to confirm these points before delivery by the quality checklist in ip-clause-review, a skill of the ip-legal plugin in Anthropic's claude-for-legal repository.